The Synthesize Bio plugin for Claude supports two RNA-seq modalities: bulk and single-cell. The plugin, which appears in the Claude marketplace, lets Claude generate and analyze gene expression data from a "virtual human" based on a natural language prompt. Its listing states the coverage in one line: "Supports both bulk and single-cell RNA-seq modalities."